A ceramic artist is adding tax reminders to her calendar and is tempted to copy the 2025 payment deadlines into every future year. The tax-season-organizer skill in Anthropic's Small Business plugin lists these quarterly estimated tax due dates for the 2025 tax year:

| Quarter | Period covered | Payment due |
|---|---|---|
| Q1 | Jan 1 – Mar 31 | April 15, 2025 |
| Q2 | Apr 1 – May 31 | June 16, 2025 |
| Q3 | Jun 1 – Aug 31 | September 15, 2025 |
| Q4 | Sep 1 – Dec 31 | January 15, 2026 |

The periods are uneven, with Q2 covering two months and Q4 covering four, and the last payment falls in the following calendar year. Copying the dates would be a mistake, because they shift by a day or two each year around weekends and holidays. The skill tells Claude to confirm the current year's dates rather than carry these forward.